**I'm a developer who uses the Claude Code CLI. My company is moving from Claude Enterprise to Claude Desktop on a cloud provider. Do I need to import my settings and sessions?**

There's no need. Your own Claude Code CLI settings, memory, and local sessions already live on your computer, so a move to Claude Desktop on 3P (Claude Desktop on a third-party provider) doesn't require importing them. Leave them in place.

That applies to what is your own. Organization-managed settings and skills synced from claude.ai work differently, so don't assume those are covered just because your personal setup stays put.